**Briefing: old names and old patterns in Zoom Virtual Agent samples**

The partner-built Zoom plugin in Anthropic's `anthropics/knowledge-work-plugins` repository is a Claude plugin for planning, building and debugging Zoom integrations. Its virtual-agent skill includes a reference titled "Versioning and Drift", which records where Zoom's sample code has fallen out of step with Zoom's current documentation.

*Names.* According to that reference, the current docs and product naming use **Virtual Agent**. The sample repo still includes three legacy terms:

- `virtual-assistant`
- `liveSDK`
- `ZMLiveSDKWebviewController`

The reference files this mismatch under "Naming Drift". A developer who reads the docs and then opens the samples will meet two vocabularies for the same product.

*How to handle the mismatch.* The skill's advice has two halves. Integration code should follow the semantics of the current docs, and it should do so while mapping the legacy symbol names taken from the samples. The docs decide what the code means, and the mapping accounts for the older identifiers that the samples contain.

*A deprecated pattern.* Drift is not limited to naming. The reference also lists the `openURL` command JSON payload under deprecated or legacy patterns, and it gives the evidence: the payload is marked deprecated in 2024 sample code comments. In this case the warning sits inside the samples themselves, so a developer copying from them should read the comments as well as the code.